**Do healthcare or school organizations face restrictions on installing Claude artifacts as desktop apps?**

Yes, some do. At the launch of the Install as app beta, which installs a Claude artifact as an app on a Mac, Windows, or Linux computer, apps aren't available to organizations with HIPAA-ready configurations.

In education, full access isn't available in Claude for Teachers or to K-12 organizations. Full access is the permission that lets an app run programs and read, change, or delete files without asking each time. For those users, installing apps may also be turned off or unavailable altogether.